A developer at a used-car appraisal service works in zsh on her laptop and in bash on the team's Linux server. On both she types Claude API commands out in full, and she wants the Tab key to finish them.

`ant`, the Claude API's command-line tool, generates completion scripts with `ant @completion`, and each shell has its own destination. On the bash server:

```bash
ant @completion bash > /etc/bash_completion.d/ant
```

On the zsh laptop, the file is named `_ant` and goes into the first directory of `fpath`:

```bash
ant @completion zsh > "${fpath[1]}/_ant"
```

Zsh takes one more step after the file is written. She either restarts the shell or reloads completions in place:

```bash
autoload -U compinit && compinit
```

The CLI also ships completion scripts for fish and PowerShell.